Seeing `MCPServerURL`, `Scope` and `AudTenant` in Claude Managed Agents code means Go; C# differs only in writing `McpServerUrl`. PHP code shows `mcpServerURL` and `audTenant`, whereas Java pairs `audTenant` with `mcpServerUrl`. These names carry the MCP server's URL, the requested OAuth scopes and your account identifier on the authorization server. In JSON they are `mcp_server_url`, `scope` and `aud_tenant` on a `wag` credential for workload authorization grants, a Claude API beta offered by request.